**What `aws-external-anthropic:CallWithBearerToken` does and does not grant**

`aws-external-anthropic:CallWithBearerToken` works at the authentication layer of Claude Platform on AWS. A principal that holds it may authenticate with an API key, sent as a bearer token, in place of AWS SigV4. No API route is tied to this action. It is meant to sit next to route-mapped actions that define what the key holder can do. For a holder who only needs to count tokens through `POST /v1/messages/count_tokens`, the pair is:

```text
aws-external-anthropic:CallWithBearerToken
aws-external-anthropic:CountTokens
```